**The Sync automatically switch**

**Sync automatically** is a switch on a git plugin marketplace in the in-app configuration window of Claude Desktop on 3P, and in version 20.24353.0 or later it controls the marketplace's pin. A pin is a full commit SHA in the entry's `ref` field, which fixes the version that devices get. Switching it off makes the window write the newest commit into `ref`. Switching it back on deletes that pin. Some marketplaces install automatically only when pinned, and for those, off begins automatic installs and on ends them.